**Q: I assumed authenticity would be a matter of originality, so it must belong with Distinctiveness in the Creative Value Lens. Is that how Claude Academy frames it?**

No. The Creative Value Lens lesson in Claude Academy's AI Fluency for Creative Work course ties authenticity most directly to Human Connection, the relationship a work facilitates. Distinctiveness (what makes a work unlike any other) and Creative Expression (the experience the work produces) are the other two value dimensions, and neither has the closest link. The lesson also splits authenticity into two parts. One part is the decisions in the work itself, and the other is what the audience perceives. An assessment of a piece's authenticity should consider both.